**Q: I'm product counsel and our launches all live in project trackers rather than legal systems. Can Claude for Legal see those?**

It can if you use Linear, Jira or Asana. The `product-legal` plugin in Anthropic's Claude for Legal, which reviews launches against house risk calibration, has MCP connectors (servers that link Claude to your data) for all three. Linear and Atlassian (Jira) each serve as a launch tracker and provide issue tracking. Asana serves as a launch tracker and provides project tracking. Each of the three connects to the customer's workspace.